After a round of edits, a warehouse supervisor's shipping dashboard is worse than it was yesterday, and she wants the old layout back without rebuilding it from memory.

Version history in Claude Data handles this:

1. Open the dashboard and open its version history.
2. Select a version to preview it. The preview is read-only and doesn't change the dashboard.
3. Click "Restore."

Restoring affects her colleagues too, because the dashboard returns to that version for everyone who opens it. The restore appears as its own entry in version history. Shift leads who have view-only access can't do this for her, since view-only access allows neither editing a dashboard nor restoring a version. Claude Data is available on Pro, Max, Ultra, Team, and Enterprise plans.